**The "Delete" option for a single Claude conversation**

"Delete" is the option in the Claude app that removes one individual conversation. Reaching it takes three steps:

1. Navigate to the conversation that should be removed.
2. Click the conversation's name, shown at the top of the screen.
3. Choose "Delete" from the options that appear.

This route acts on the conversation that is currently open. Removing several conversations together uses a different path, through the Recents list.